An attacker who plants malicious text to hijack or bend the instructions of an AI assistant is carrying out prompt injection. Among Claude Code's defenses, the Manual permission mode makes sensitive operations wait for the user's explicit approval. Such safeguards lower the risk significantly without removing it, since complete immunity to every attack isn't possible for any system, and Anthropic advises keeping good security practices with any AI tool.